**Traceback mentions `httpx2`, which I never imported. It came up while streaming a Claude response in Python. What is it?**

`httpx2` is the HTTP library that the Claude Python SDK runs on. When a connection drops or stalls partway through a stream, the exception you get is `httpx2.TransportError`, and the SDK's broad `APIError` class doesn't catch it. `APIError` does handle the other failures: error responses from the API, error events inside a stream, client timeouts, and connection failures that happen before a response arrives. Streaming code needs both handlers:

```python
try:
    read_stream()  # your streaming code
except anthropic.APIError:
    ...  # API, stream-event, timeout, or pre-response connection error
except httpx2.TransportError:
    ...  # connection dropped or stalled mid-stream
```